**Testing once for every reseller**

A small company licenses a library reference-desk chatbot to resellers who each choose their own cloud. It can afford to tune prompts for one model only, and long patron chats must shrink without a stall. Background compaction handles that: in this Messages API beta (header `compact-2026-09-04`), a summary is written while the chat continues and then replaces the messages it covers.

Six models appear on every platform's list for it: Claude Opus 5.5, Opus 5, Opus 4.8, Sonnet 5.5, Sonnet 5 and Haiku 5.5. Each is listed on the Claude API, Amazon Bedrock, Amazon Bedrock (bedrock-runtime), Claude Platform on AWS, Claude Models on Google Cloud (Google managed) and both Microsoft Foundry hostings. If the company wants a Haiku model, the choice is Claude Haiku 5.5, since no other Haiku is listed for background compaction anywhere.